A brewery-distribution ordering app caches each wholesaler's approval state and stores the record's modification time next to it. The Java code refreshes an entry only when that time moves forward. One wholesaler's entry stayed wrong for days.

The timestamp is the user profile's `updated_at` field on Claude Platform, written `updatedAt` in Java and PHP and `UpdatedAt` in C# and Go. A change in a customer's Enterprise Frontier Safeguards (EFS) status doesn't always update it, so an unchanged `updatedAt` is no evidence that the status held still, and the field can't pick out which customers to check again.

Two triggers replace it. The `user_profile.program_status_updated` webhook event names, in `data.user_profile_id`, a customer whose status might have changed. A scheduled check catches the changes that send no event. Either way, the app calls `GET /v1/user_profiles/{id}` and overwrites the cache entry with `programs.efs`.